**Migrating from threshold to on-demand compaction: can my append logic stay?**

*Today I just add every Claude API response to the history and move on. I expect the same to work after switching.*

It has to change. With compaction at a token threshold, appending the response as usual is correct, because the API drops what came before the compaction block (the block that carries the summary). You never prune anything.

Compaction on demand leaves the swap to you. Take the returned block, put it first in `messages`, and remove the messages it summarizes, so that the block stands in their place. Tacking it onto the end of the existing history is the wrong shape for this kind.

Both kinds are in beta, and each has its own beta header, so update the header during the migration as well.